The admissions coordinator at a driving school, Priya, inherited Snapchat ads that were already running. She needs to adjust how much the school spends, change who sees the ads, update the form that collects enquiries from prospective students, and bring figures to the owner. She is wary of any tool that could move money without asking her.

Markifact's listing for Snapchat Ads by Markifact, a Claude marketplace plugin, covers each of those tasks. It says that Markifact's Snapchat Ads MCP, the tool that does the plugin's work, manages budgets, audiences and lead forms, and that it pulls reports. Budgets correspond to Priya's spending, audiences to who sees the ads, lead forms to her enquiry form, and reports to the owner's figures. The listing also states that every change waits for the user's approval, so a budget adjustment would be held until Priya approves it.